Finding out which tabs are open in the browser, and what each one's tab_id, title and URL are, takes a single action in the browser toolset of the Claude beta Messages API. The listing covers every open tab, not just the active one. The action that produces it is `list_tabs`, and its input is typed as `BetaBrowserListTabsInput`.